**How to write approved changes with the Common Room watchlist skill**

After its report on changed accounts and champions, the watchlist skill in the partner-built Common Room plugin (anthropics/knowledge-work-plugins) can write to the workspace. Its instructions to Claude follow this order.

1. **Get the seller's picks and approval.** Only the rows the seller chooses are written, and only after the seller approves what will be written.
2. **Record the moved champion.** commonroom_update_object changes the person's title and company, and commonroom_create_object creates the person where an update doesn't apply. The new company is saved too if it isn't in Common Room.
3. **Handle segments.** A segment holds contacts or organizations. commonroom_update_object adds contacts or accounts to one, and commonroom_create_segment creates it if needed. A champion who moved with Possible fit, for instance, is saved and added to a "Champions — moved" segment for review.
4. **Note the loss on the old account.** commonroom_create_object, with objectType Note and the organizationId, adds a note to an account that lost a champion. The note says only what the data shows, with dates.
5. **Hand off the rest.** Sequences, call lists and CRM exports go through the contact-actions skill. A champion who moved to a Strong-fit company that is not a customer is first saved along with the new company, then enrolled in a champion-moved sequence by way of contact-actions. The same skill is the route when several contacts show the same signal and the suggestion is to enroll them or push them to a call list.
6. **Report the outcome.** The seller is told what was written and what was rejected, with the reason for each rejection.